`strictPluginOnlyCustomization` is the Claude Code managed setting that blocks skills, agents, hooks, and MCP servers from user and project sources, and two other keys pair with it. Adding `strictKnownMarketplaces` lets an administrator decide which marketplaces users can install plugins from. Adding `disableSideloadFlags` makes Claude Code reject the CLI flags that sideload plugins, agents, and MCP servers for a single run.

```json
{
  "strictPluginOnlyCustomization": true,
  "strictKnownMarketplaces": [
    { "source": "github", "repo": "acme-corp/plugins" }
  ]
}
```